Claude Tag can search the web from a Slack channel even when the admin has added no domain entry, set up no connector, and left the environment setting alone. No allow layer comes into play, because the search doesn't run inside the channel's sandbox; Anthropic's servers perform it. The feature responsible is web search, which is Anthropic's built-in web search tool.